**Q: There are so many Claude Code security controls. Where does Anthropic suggest a company actually begin?**

With a pilot on one repository. Anthropic's "The enterprise guide to securing coding agents" (November 23, 2026) recommends this as the way to see how the controls hold up in an organization's own environment before widening the rollout.

The guide says its controls, which include permission rules, hooks, sandboxing and centrally managed settings, work as layers, each covering what the others miss. A single-repository pilot tests those layers together before Claude Code is extended further across the organization.